No background process keeps an exported admin token fresh, so a person managing a Claude Console organization through the Claude Platform `ant` CLI has to renew it by hand. Recovery has two levels. The lighter one repeats `export ANTHROPIC_AUTH_TOKEN=$(ant auth print-credentials --profile admin --access-token)`, which fetches a new token if the old one expired. The heavier one, for when that doesn't help, repeats your original `ant auth login` command and then the export. The sign that the short-lived `org:admin` token needs this treatment is requests coming back with status 401.